A developer at a university's IT department tries to add a repository to one of Claude's Slack configurations and gets a `400`. She lists where the configuration is attached and sees only ordinary channels, so nothing looks wrong.

If the error code is `bundle_attachment_not_supported`, the Claude Tag Bundle has an attachment that the Claude Tag API (beta, for Claude Enterprise organizations only) doesn't support. Examples are an attachment to a project or to an Enterprise Grid as a whole.

Her list looked clean because it shows Bundle targets, each recording one Bundle attached to one Slack channel or workspace. Most unsupported attachments have no Bundle target, so they might not appear there.

For such a Bundle, the API still allows deleting credentials. Every other change to its contents returns the same error. The repository has to be added in claude.ai by someone who can change Bundles there.